**We pay Anthropic directly for the Claude Platform. Can our Claude usage inside Warp be billed by Anthropic too?**

Yes, through linked billing, which Warp supports as a beta feature. The condition is the one you describe: Anthropic has to bill your Claude Platform organization directly. If it does, you can link that organization in Warp, and Anthropic then bills you for the Claude usage that happens in Warp. According to Warp's Claude Marketplace listing, that usage can go against an existing Anthropic commitment or be paid as you go. The link covers Claude usage; any subscription Warp charges is billed separately, and some credits can't be used.